A follow-up request to Claude Opus 5.5 came to 583 input tokens after an opening request with 64 tokens of input and 505 of output. Hidden thinking made up 163 of those output tokens. The example illustrates how the Claude API sizes kept thinking blocks, the earlier reasoning that stays in the context. Each one is measured by the complete thinking behind it, so a block whose `thinking` text is empty still carries its full token count.